How heavily is a stock shorted, what does borrowing it cost, how many days to cover are there, and how many shares remain to borrow? Those four short-interest questions match the headline data of one plugin in the Claude marketplace, which also adds a short score named after its maker. The plugin is ORTEX, the score is the ORTEX short score, and short interest is what its listing leads with.